**Two of our services take turns handling the same conversation, and cache diagnostics keeps answering `previous_message_not_found` at each handoff. Both send `diagnostics`. Ideas?**

See whether the services run in different workspaces. Cache diagnostics on the Claude Messages API looks up the previous request's fingerprint within one organization and workspace. If the request behind your `previous_message_id` ran anywhere else, the result is `previous_message_not_found`.

The check depends on the platform:

- **Claude API:** compare the `anthropic-workspace-id` response header on the two responses.
- **Claude Models on Google Cloud (Anthropic managed):** compare the workspace ID in the two request URLs.

Different values confirm the cause. If they match, consider timing, since fingerprints expire after a short period and the same type appears when too much time has passed.